Azure AI Foundry traffic from Claude Desktop on 3P (third-party) can go through a gateway or proxy in place of `https://RESOURCE.services.ai.azure.com/anthropic`. That gateway receives whatever credential Foundry would have received: an Entra ID token for the user, the API key, or the output of the helper script. For this reason the address should belong only to a gateway or proxy the organization operates itself. The complete base URL, including its path, goes in as a string under "Azure AI Foundry base URL", a setting introduced in version 2.110.0 with the key `inferenceFoundryBaseUrl`.